**Q: My agent has to fill in web forms, read what's on the page and hop between tabs. It never leaves the browser. Computer use, yes?**

The browser use tool is the closer fit. When the whole task occurs inside webpages, as with filling forms, reading page content and working across tabs, Claude Platform's browser use tool matches it better than computer use, which operates a full desktop. With browser use, your application drives a browser that it controls and returns screenshots or page state to Claude. Computer use remains the choice for GUI work that narrower tools can't reach, for example a workflow across multiple desktop apps. The browser entry in the `tools` array is `{ "type": "browser_toolset_20260801" }`.